A consultant's script for attaching a client's Claude Tag Bundle to Slack fails with HTTP 403, and his log records only the status number. The beta Attach Bundle endpoint of the Claude API, `POST /v1/organizations/claude_tag/bundles/{bundle_id}/targets`, reports which case occurred in the response body, under `error.details.error_code`. Four codes come with status 403:

- `api_key_scope_missing`
- `claude_tag_writes_not_enabled`
- `compliance_configuration_restricted`
- `organization_level_scoped_api_key_required`

The endpoint can also return the general HTTP errors that any method of the API can return. Logging `error.details.error_code` next to the status lets him tell the four 403 cases apart when he reports the failure to the client.